**Overriding `close()` in a computer toolset driver**

`close()` on `BetaAbstractComputerToolset20260801`, the Anthropic TypeScript SDK's beta base class for computer toolset drivers, waits for calls that are in flight. A subclass that overrides it should therefore make `await super.close()` its first step and close the backend, the connection that reaches the desktop, only afterward.

```ts
override async close() {
  await super.close(); // first: it waits for calls in flight
  await this.backend.close();
}
```